**Q: My understanding is that Anthropic's Model builder template produces a financial model once and then leaves the upkeep to you. Is that how it works?**

That understates its scope. Model builder both builds and maintains financial models. It draws on three kinds of material: filings, data feeds, and analyst inputs. The template is part of the research and client coverage group among Anthropic's ten pre-built finance agent reference architectures, each of which packages the skills, tools, and data connections a specific workflow needs. Firms can customize Model builder to their own modeling standards, along with their data sources and review steps. Analysts remain involved, since Anthropic's guide for the financial industry says they review, iterate on, and approve the outputs.